**I always lumped ZDR and HIPAA together as one "compliance" checkbox. For Claude's thinking titles, does a yes on one mean a yes on the other?**

No, they are separate statuses, and thinking titles land differently on each. Titles, the beta status lines that stream on the Messages API while Claude thinks, are eligible for zero data retention (ZDR), with the qualification that restrictions apply to Covered Models. They are not eligible for HIPAA.

That second status has a concrete effect: when a HIPAA-enabled organization sends the `thinking-display-titles-2026-12-01` beta header, the request returns a 400 error. Such an organization should omit the header and use a display value other than `"titles"`. Track the two statuses on their own lines, because ZDR eligibility here says nothing about HIPAA.